**Q: My tool-calling script is misbehaving and I want to log something useful from each Claude Messages API reply. What's worth printing?**

Four attributes on the response object in the Anthropic Python SDK give a quick picture. `response.id` is the message identifier and starts with `msg_`. `response.stop_reason` says why generation stopped, `response.model` names the model, and `response.content` is the list of content blocks.

```python
print(f"Response ID: {response.id}")
print(f"Stop reason: {response.stop_reason}")
print(f"Model: {response.model}")
print(f"Content blocks: {len(response.content)} blocks")
```

One Claude Cookbook run printed `msg_011Cfdj5KspNpopEXyAhbhct`, `tool_use`, `claude-sonnet-5-5` and 3 blocks. Log the `id` of each `tool_use` block as well. Those IDs start with `toolu_`, such as `toolu_014FismJG9gGgQfUSw9WVjGs`, and they are the values that your tool results reference through `tool_use_id`.